**We keep our client meetings in Jump. My understanding is that, once it's connected, I could ask Claude to find past meetings on a topic and pull up what was said. Have I got that right?**

That's correct. With the Jump connector from the Claude marketplace, Claude can list and search your meetings by date or by keyword, and it can retrieve transcript snippets and AI-generated summaries from them. It can also run semantic search, which matches on meaning instead of exact wording, across the content of both meetings and documents. Beyond that, Claude can look up contacts and meeting participants. All of this is read-only and limited to your authenticated Jump account.